**Our worker calls Claude in Microsoft Foundry with a Microsoft Entra ID token fetched at startup. It runs fine, then gets `401 Unauthorized` after about an hour. Why?**

The timing points to expiry: Entra ID access tokens typically expire after 1 hour. On a 401 with Entra ID authentication, confirm that the token is valid and unexpired. In Anthropic's Python SDK, you can give the Foundry client a token provider instead of handling a single token yourself:

```python
from anthropic import AnthropicFoundry
from azure.identity import DefaultAzureCredential, get_bearer_token_provider

token_provider = get_bearer_token_provider(
    DefaultAzureCredential(), "https://ai.azure.com/.default"
)

client = AnthropicFoundry(
    resource="example-resource",  # your resource name
    azure_ad_token_provider=token_provider,
)
```